Lowercase and uppercase values sit side by side in a TRES Finance ledger link, and each filter expects its own form:

```
?platforms=bitcoin&assetClasses=CRYPTO&actions=SEND
```

Platform names (`ethereum`, `bitcoin`) are lowercased rather than written as the uppercase enum, as are the bookmark types given to `filterByBookmark`. Capitals appear in asset class IDs (`CRYPTO`, `FIAT`, `NFT`), in financial action names (`SEND`, `RECEIVE`) and in the tag IDs for `activities` (`SPAM`, `STAKING`), which also accepts `no-label`. The casing rules are laid down by tres-ledger-link in the TRES Finance plugin for Claude Code.